For an agent on Claude Sonnet 5.5 that should respond without thinking first, `{type: "disabled"}` is the wrong value and returns a 400. The working mode skips thinking before the response, though its parser should still expect thinking blocks, since brief updates written between tool calls arrive in that form. The mode fails with a 400 at `xhigh` or `max` effort, alongside `block_binding`, `budget_tokens` or `display`, and on every model other than Claude Sonnet 5.5. It is set with `thinking: {type: "between_tools"}`.